**Who authenticates `git push` from the agent's sandbox?**

*Claude Managed Agents session with a GitHub repo attached. Where does the GitHub token get applied?*

A git proxy applies it, outside the sandbox. When a repository is attached as a `github_repository` resource, Git operations on it are routed through that proxy. This covers `git pull`, `git push` and GitHub REST calls. The proxy injects the resource's `authorization_token` after the request has left the sandbox, so the agent can pull and push without the token being placed where its code runs. The mechanism parallels MCP tool calls in Managed Agents, where an Anthropic-side proxy adds the credential to the outbound request.